Hannah runs IT for an architecture firm on a Claude Team plan. She wants all forty designers connected to their document tool from Claude without each person approving access, and she asks where she tells the tool whose word to trust.

The feature is Enterprise Managed Auth, available on Claude Team and Enterprise plans and shown in Claude as auto-connect. The tool's authorization server accepts signed identity assertions only from trusted issuers, and an administrator like Hannah registers them for the firm's workspace, its tenant in the tool.

She has two possible routes. She can enter the issuer URL in the tool's own admin settings. If the vendor supports express admin setup, which is the recommended route, she registers it from Claude: she clicks **Connect** in auto-connect setup, approves one consent screen, and Claude sends the issuer URL to the tool.